**I only plan to add the resumption header on the request that actually resumes a thread. Good enough?**

No. To use Resumable Messages on a message thread in the Claude API, every request of the thread has to send two beta headers, not just the resuming one:

- `message-threads-2026-08-12`
- `resumption-2026-10-08`

Set both from the thread's first request onward. Resumable Messages is the beta feature that lets a paused turn continue by means of a resumption token, and on a thread you are the one who keeps that token. Don't assume it always arrives: a response on a thread might not get a token, so check for one before building the continue request and have a path for the no-token case.